# How to start Claude Code in a project, and what it can then reach

Claude Code is a terminal-based agentic assistant. These steps set up a session with the right access.

**1. Go to the directory you want to work in and start it.**

```bash
claude
```

The directory matters because it sets the project. Claude Code gains access to the files there and in every subdirectory. Files in other locations may be reachable as well, depending on your permission mode.

**2. Rely on the git state it already has.** The current branch, any uncommitted changes and the recent commit history are available to Claude Code, so a request can refer to them directly.

**3. Treat your command line as available.** Claude Code has access to your terminal, meaning any command you could run yourself. That includes build tools, git, package managers, system utilities and scripts.

**4. Record standing instructions.** Put project-specific instructions, conventions and context into CLAUDE.md, the markdown file for what Claude should know every session. A repository that keeps an AGENTS.md for other coding agents has an alternative, since Claude Code can read AGENTS.md in place of a CLAUDE.md.

**5. Ask for the task, whether or not it is coding.** Claude Code excels at code, yet it can help with any work the command line supports. Each of these requests is in scope:

```text
write docs for this project
run the build
search these files for the old function name
research this topic
```